A nonprofit program director has a long report and several pages of meeting notes, and the board meets on Thursday. Her chair wants slides he can change himself, while the other members want a fixed copy to read on their phones.

Plus AI MCP, a plugin on the Claude marketplace, covers both needs. From within Claude, it turns documents, notes and source material into decks. The presentations it creates are native PowerPoint files in PPTX format. It exports two kinds of file: editable PowerPoint files and PDF files. The director can connect her Plus AI account, have the report and notes turned into a deck, then send the editable PowerPoint file to the chair and the PDF to everyone else. Creating the deck requires eligible account access and uses her Plus AI credits.